**Q: I assumed a recurring Claude Code job meant leaving my laptop on overnight or maintaining a workflow file. Is that still the case?**

Not if you use a cloud scheduled task, the feature formerly known as a routine. It packages three things: a prompt, the repository it works on, and any connectors it needs. Each time its trigger fires, that package runs in the cloud on Anthropic's infrastructure.

You write no script, run no server, keep no machine awake and maintain no workflow file. You describe the job once.

One caution before you depend on it for anything important: Claude Code cloud scheduled tasks are a research preview, so their behavior and limits may change.